**Design check for a Java consumer of Claude Managed Agents events: I collect paused tool calls in a list, then approve the batch once the session reports idle. Sound right?**

Move the approvals earlier. Answer each paused call at the moment its tool-use event arrives, in the `isAgentToolUse()` or `isAgentMcpToolUse()` branch, whenever `evaluatedPermission()` holds `ASK`. That removes the need for the list.

The idle branch sends nothing. A session-idle event with stop reason `requires_action` means the session is waiting on your client, and the loop's only job there is to keep streaming:

```java
if (event.isSessionStatusIdle()) {
    if (!event.asSessionStatusIdle().stopReason().isRequiresAction()) break;
}
```

In this Anthropic Java SDK pattern, the confirmation (`BetaManagedAgentsUserToolConfirmationEventParams`, allow or deny) belongs to the tool-use branches, and the idle branch only decides between leaving the loop and reading on.